Three conflicts limit where `fallbacks` can appear on a Claude Messages API request. The field, which sets up server-side fallback (beta) so that the API retries a refused request on another model, can't be combined with batch processing. It also can't be combined with a fallback credit token, or with the client-side fallback middleware that has the SDK do the retrying.